# Code review: moving a Rust Bedrock client to a regional Claude endpoint

**Change under review.** A Rust service calls Claude Opus 4.6 on Amazon Bedrock's `bedrock-runtime` endpoint. The author is switching from the global endpoint, which routes dynamically, to the US regional (CRIS) endpoint, which routes within a geography. The submitted client:

```rust
let client = bedrock::ClientBuilder::from_env()
    .region("ap-southeast-2")
    .build()?;
let model = "us.anthropic.claude-opus-4-6-v1";
```

**Comment 1: the model ID is right.** Replacing `global.` with a regional prefix is how a regional endpoint is selected. For any future model change, confirm that the new model takes the prefix in use.

**Comment 2: region and prefix disagree.** The destination region must fall under the prefix. `ap-southeast-2` pairs with `au.`, while `us.` calls for a region such as `us-west-2`.

**Comment 3: a header is missing.** In the Rust SDK, models numbered 4.6 or lower require `anthropic-version` set to `bedrock-2023-05-31` through `default_header`. That requirement holds for `global.` IDs and regional IDs alike.

**Revised version:**

```rust
use anthropic::{
    platforms::bedrock,
    types::messages::{MessageCreateParams, MessageParam},
};

#[tokio::main]
async fn main() -> anthropic::Result<()> {
    let client = bedrock::ClientBuilder::from_env()
        .region("us-west-2")
        .default_header("anthropic-version", "bedrock-2023-05-31")
        .build()?;

    let model = "us.anthropic.claude-opus-4-6-v1";
    let question = MessageParam::user("Hello, world");
    let params = MessageCreateParams::builder()
        .model(model)
        .max_tokens(256)
        .messages([question])
        .build();
    let message = client.messages().create(params).await?;
    Ok(())
}
```

The builder comes from `anthropic::platforms::bedrock`, starts at `from_env()`, and receives its region through `.region(...)` before `.build()?`. Approved with these two fixes.